A developer of a scientific literature review assistant knows how to place `cache_control` markers on content blocks to pick where a cached prefix ends. Now his fast model consults a stronger one, and he is hunting for the right spot to mark a boundary in what that stronger model reads. With the advisor tool of the Claude Messages API (beta header `advisor-tool-2026-03-01`), the `caching` object involves no such placement. It sits on the tool definition and acts as an on/off switch for caching the advisor model's own transcript across calls in a conversation.

```json
{
  "type": "advisor_20260301",
  "name": "advisor",
  "model": "claude-opus-4-8",
  "caching": {"type": "ephemeral", "ttl": "1h"}
}
```

Although the shape may remind him of a breakpoint marker, it isn't one. The server decides where the cache boundaries fall. His part is to include the object, or to leave `caching` at `null` to keep it off.